A junior developer sees Claude Code ask whether it may run a tool. She does not want it to, and her instinct is to type "stop" and hit Enter instead of hunting for the right option. She is unsure what that does to the request and to the word she typed.

Claude Code 2.1.359, released January 5, 2027, defined this for tool and network permission prompts. Typing words other than "yes", such as "stop", and pressing Enter began answering No. The typed words are put in the message box, so they are still there for her afterward.

In her case the action is refused and "stop" appears in the message box. One condition limits this: the change applied outside screen reader mode, so a person using that mode should not count on it.